**If I switch skill scanning off, the skills it modified go back to how they were, right?**

That's a mistaken assumption. In Claude Desktop on third-party (3P), a scan with a **Pass** or **Caution** result changes some characters in the text files of a skill or plugin, and the app keeps no copy of the originals. Turning scanning off doesn't restore them. Switching it off does open a way to repair the damage by hand: while scanning is off, a user can upload their own copy of the skill or plugin again, and Claude Desktop saves that upload unchanged. This works only if the user still has the original files somewhere outside the app.